**Time, cost and prerequisites for a moderation run**

About a dollar and roughly 10 to 15 minutes cover a default run, since real API calls are made; both double with `RUN_FULL_EVAL=1`. The machine needs Python 3.10+, the packages `"anthropic>=2.0.0"` and `python-dotenv`, and an `ANTHROPIC_API_KEY` in a `.env` file or the environment. Two local modules supply the logic: `engine.py` provides `evaluate` and `validate_document`, while `pipeline.py` provides `compile_policies`, `compile_single_rule` and `extract_fields`. These are the requirements of the Claude Cookbook notebook "Content policy enforcement with Claude", whose committed outputs come from a full run and can be read without executing anything.